The briefing guide for the weekly-prep-brief skill, in the partner-built Common Room plugin, ends its week overview priorities with an item meant for starting the conversation. Claude is to flag recent company funding, a product milestone or strong community advocacy prominently at the top of the weekly brief. The guide adds the note "use as opener" to this item, marking these three kinds of news as material for opening the meeting.